A plant nursery chain has 450 customer questions lined up to test its Claude-powered gardening advisor. The head grower has to approve them, and he will plainly not read 450 messages about yellowing leaves.

The Claude API skill's build-eval workflow (`/claude-api build-eval`) normally has the app's owner look at every input of an eval, the graded test set for the app. Well past a hundred cases that stops being realistic, so the review is split in two. The owner reads a stratified sample, one drawn from each group of cases so that no kind goes unseen. Programmatic checks cover the remainder.

Here the developer samples across pests, watering, soil and houseplants, shows the grower the full text of those questions, and runs the checks on the rest. Building still waits until the grower has looked and said yes.